Session transcripts in Claude Managed Agents (beta) stay stored until the developer deletes them, since sessions are resources that hold state. Removing a transcript therefore takes a deletion on your side. In data retention terms, Managed Agents is marked not eligible for ZDR, short for zero data retention. Only the self-hosted form of Managed Agents, under Legacy ZDR, is exempt from that rule.